Four cases escape the Anthropic SDK for Rust's review rule against new runtime checks: null-checking an optional value, a value that settles a security or permission question, a tool runner parsing model tool input into the tool's declared type, and an otherwise-throwing read into a possibly non-object error body (fields read still pass through as-is). Elsewhere, when code could proceed without it, newly checking an API response, tool input included, or type-checking input covered by the caller's types is "Important". Being more idiomatic, more robust, or clearer about a value bound to fail anyway is no justification under REVIEW.md in anthropic-sdk-rust.